A construction project coordinator keeps site notes in OneNote and tracks open defects in a SharePoint list. Claude summarizes his Outlook threads without trouble, but it cannot work with the notebook or the list, so he exports both and attaches the copies. His company uses Claude Desktop on third-party inference, connected to Microsoft 365 through the service that Anthropic hosts.

The gap comes from the choice of connector. Claude Desktop on third-party inference offers two Microsoft 365 connectors, a remote one hosted by Anthropic and a local one built into the desktop app. Only the local connector works with SharePoint lists, sharing links, HTML pages on SharePoint sites, and OneNote. The remote connector does not handle those four. To end the exports, his administrator sets up the local connector.